**Q: We haven't connected our ERP. Am I right that the journal-entry skill in Anthropic's finance plugin can still work from a spreadsheet?**

Yes. With no data source connected, the journal-entry skill (anthropics/knowledge-work-plugins) has Claude suggest connecting an ERP or data warehouse, pasting trial balance data or uploading a spreadsheet. Claude is told to ask for the trial balance or general ledger (GL) balances for affected accounts, subledger detail or supporting schedules, and optionally prior period entries.

When an ERP or data warehouse is connected, the skill tells Claude to fetch the data itself: pull the period's trial balance, subledger detail for the relevant accounts and prior period entries of the same type, and identify current GL balances for the affected accounts.